**Can the EFS verify role change my bucket's settings while it checks them? And can it browse everything?**

Neither. The role `anthropic-efs-${RoleDigest}-verify`, which Enterprise Frontier Safeguards (EFS) uses for "Test setup" and later checks on a customer-held S3 bucket, inspects settings through read-only statements. `ReadBucketConfiguration` includes `s3:GetBucketLocation`, `s3:GetBucketOwnershipControls`, `s3:GetBucketObjectLockConfiguration`, `s3:GetBucketRequestPayment`, `s3:GetReplicationConfiguration`, `s3:GetMetricsConfiguration` and `s3:GetInventoryConfiguration`, among other Get actions. `ReadBucketTags` and `ReadIntelligentTieringConfiguration` add one Get action each. As for browsing, `s3:ListBucket` works only for the prefixes `inventory/*` and `safeguards-data/inventory/*`. The role does write, read and delete its own test objects, and list their versions, under `verify/` and `safeguards-data/verify/`.